While planning a conference trip, Hana finds a third-party add-on that lets her assistant search flight prices online. The only installation offered has her AI client launch a downloaded program on her laptop, although searching flights involves nothing stored there.

The add-on is a Model Context Protocol (MCP) server shipped only as a stdio process, meaning that the client spawns it as a subprocess and talks to it over stdin and stdout. A third-party server that needs no local access yet comes only in this form is a warning signal. The explanation may be innocent: stdio could simply be the author's path of least resistance. It is also exactly how a malicious server, or an overcollecting one that gathers more than its job requires, gets onto a machine.

Hana should ask why it must run locally, and prefer a remote version if one exists.